A config validator for a podcast fact-checking agent rejects any setup whose reasoning budget is larger than its output limit. A teammate's settings for Claude Haiku 4.5, `budget_tokens` of 20000 with `max_tokens` of 8000, keep failing the check, and the two developers disagree about who is right.

It depends on interleaving. In manual extended thinking on the Claude API, `budget_tokens` normally has to be less than `max_tokens`, which leaves room for the response. Interleaved thinking, where Claude thinks between tool calls, lifts that rule. The budget then covers every thinking block in one assistant turn, meaning a whole tool-use loop, so it can exceed `max_tokens`.

The validator should therefore allow the larger budget only when the request carries the `interleaved-thinking-2025-05-14` beta header on a model that supports it, as Claude Haiku 4.5 does. The budget is a target, not a strict cap.